IT has gone through everything for a supply chain analyst whose Claude for Excel keeps returning a 401: her account is in the assigned group, the enterprise application assignment is fine, and the configuration is correct. Her company connects the Claude for M365 add-ins to a third-party platform with Microsoft Entra ID sign-in.

The add-in renews an Entra ID sign-in silently, and it might no longer be able to. When the checks find nothing wrong and the error continues, a fresh sign-in helps:

1. Log out of the add-in.
2. Select Authorize access if it appears.
3. Select Continue on the form for the connection type.

Logging out deletes saved Outlook conversations, which is why this step follows the checks instead of replacing them.